# Worked example: reducing context use in a Claude Code project

Maya's Claude Code project has three MCP servers, a 400-line checked-in CLAUDE.md, and no code intelligence plugin. She wants to know where context is going and what to change.

**MCP servers.** MCP connects Claude to external services and tools. Maya runs two commands:

```
/mcp
/context all
```

The first reports the connection status of each server. The second shows how many tokens each loaded MCP tool uses. Idle tools consume minimal context because tool search is on by default: session start brings in only tool names and server instructions, and a tool's full JSON schema is deferred until Claude needs it. She disconnects one server that she isn't actively using. For the remote servers she keeps, Claude Code reconnects automatically if they drop.

**CLAUDE.md.** This file of persistent instructions is about twice the recommended size, which is under 200 lines. Maya runs `/doctor` to get trim proposals for it, then moves the database schema notes into a skill, a markdown file whose content loads on demand.

**Code intelligence.** This feature connects Claude to a language server for symbol-level navigation and live type errors. The LSP tool stays inactive until a code intelligence plugin for the language is installed, so Maya installs one. From then on, type errors and warnings load after each file edit, and definition, reference, and type information loads when Claude looks up a symbol. The cost is low, and total context use can even fall, since a symbol lookup often replaces a broad file read.